**First time parsing web fetch output from the Claude API. Which fields do I read, and do PDFs look different?**

A successful result has the type `web_fetch_result` and three fields to read: `url` is the address fetched, `content` is a `document` block holding what came back, and `retrieved_at` is the retrieval timestamp. PDFs keep that outer shape, but the document's `source` carries the file base64-encoded:

```json
{
  "type": "web_fetch_result",
  "url": "https://example.com/paper.pdf",
  "content": {
    "type": "document",
    "source": {
      "type": "base64",
      "media_type": "application/pdf",
      "data": "JVBERi0xLjQKJcOkw7zDtsOfCjIgMCBvYmo..."
    },
    "citations": { "enabled": true }
  },
  "retrieved_at": "2025-08-25T10:30:02Z"
}
```

For a text page, `source` has `"type": "text"` and `"media_type": "text/plain"`, with readable text in `data`. The whole object sits in the `content` of a `web_fetch_tool_result` block.